**We moved a telemetry destination from hand-picked workspaces to "All except". Do our existing add/remove grants still cover changing the exclusions?**

They don't. On Claude Platform on AWS, `AddTelemetryDestinationWorkspace` and `RemoveTelemetryDestinationWorkspace` work only on a destination whose **Workspaces** option is **Selected**. An **All except** list is changed with `UpdateAccountTelemetryDestination`, the IAM action for `POST /v1/organizations/telemetry_destinations/{id}`.

That is a broader grant than the ones you had. The update action is account-scoped, needs `Resource: "*"`, and should go only to principals you trust with all of the organization's telemetry, since a destination can export from every workspace in every region. Review who should maintain the exclusions before handing it out.